More people at one of his customers are using the product this quarter than last, and the team there has started trying capabilities it had never touched. An account manager wonders whether that is a reason to call or just pleasant background.

The signals guide in the Common Room plugin's account-research skill lists both observations among product signals, the 1st-party category, and gives each its own reading. "Active seats increasing" means expansion within the account, which makes it an outreach opportunity. "Feature adoption (new features used)" means product engagement is deepening, and the guide marks it as good for expansion talk. So the seat growth gives him grounds to reach out, and the newly adopted features support turning the conversation toward expansion. Because the two signals point the same way, the guide's principle on clusters also applies: together they are much stronger than either alone.